`NO_PROXY` has no role in a Claude Enterprise MCP tunnel stack that runs behind a forward proxy. You don't need it, since the forward proxy is used solely for connections to Anthropic. `HTTP_PROXY` should not be set either. The variable that does get a value is `HTTPS_PROXY`, given to the setup component and the tunnel client, and the address in it starts with `http://`, as in `http://proxy.example.corp:3128`. Networks without a forward proxy skip this configuration.